**Claude Code v2.1.319 and interrupted PostToolUse hooks**

Claude Code v2.1.319 is the version boundary for how `PostToolUse` hooks, the handlers that run after a tool completes, respond to an interruption. In earlier versions, interrupting the turn with a message meant the hooks didn't start, and a hook that was already running was stopped. The current behavior, in which the hooks run on a finished tool's result and have 10 seconds after `Ctrl+Enter` ends the turn, differs from what those older versions did.